**Different files in one store: will they clash?**

Question: Hello! Beginner here. Two of my Claude Managed Agents sessions run in separate self-hosted sandboxes and share a memory store. One edits file A, the other edits file B. Should I worry about conflicts?

Answer: Not in that case. A conflict means that one and the same memory changed both in the store and in the sandbox since the previous sync, where a sync is the worker exchanging changes between the store and the local files. Edits to different memories don't meet that definition, and neither does a change on one side only. Deletion does count as a change, so if one session's deletion of A reaches the store while the other has edited A since its last sync, that is a conflict. The feature is in beta.